**Picking a starting point for how hard the model works**

An agronomy startup is wiring Claude Fable 5.2 into a tool that reads soil reports and weather history and proposes crop rotations. The configuration file has a blank for how deeply the model should reason, and the engineers disagree: one wants the cheapest-sounding setting, another the strongest.

The control in question is the effort parameter, which sets thinking depth on Claude Fable 5.2, a model whose adaptive thinking is always on. All five levels are supported: `low`, `medium`, `high`, `xhigh`, and `max`.

The place to begin is `high`, where most of the model's gain in capability already shows. It is also the API default, so a request that sets no effort runs there. The team can build its rotation test cases at `high` first, and consider `xhigh` only for its hardest long-running agentic work where it has measured a gain.